The hostname looks public, yet a brewery's developer can't get Anthropic's trial call to reach her prompt-review service. Her DNS record points the name at a private office address, and the result reads "Transport error".

That result is expected from **Test connection** in Inference hooks, the Claude Enterprise feature that holds prompts and tool calls for an AI security server's allow or deny verdict. Three results concern the address:

- **URL rejected:** the URL failed a structural check, so use an `https://` URL on port 443.
- **Private or internal IP:** the host written in the URL is a private or internal IP address, an IPv6 address, or `localhost`.
- **Transport error:** DNS resolution, the TLS handshake, or the connection failed, or the hostname resolves to a private address.

She needs a publicly routable host for the service.